`using cached policy` is wording that can appear in Claude Code's "Remote managed settings failed to load" warning, in the part of the line that says which policy the session runs on. It means Claude Code has server-managed settings cached from an earlier successful fetch and is running the session on them. One exception applies: the withheld environment variables are not part of what the session gets from that cached policy.